**Checking that a new connection really arrived**

Omar manages his company's Claude account at claude.ai. He has just added a connection, meaning access to an outside service, for the recruiting team's Slack channel. Before telling the recruiters it's ready, he wants proof that doesn't involve inventing a test task.

Claude Tag, the Claude app in Slack, can report what it reaches from a channel. Omar starts a new thread in the recruiting channel and asks:

```
@Claude what can you access from this channel?
```

If the change worked, Claude's answer lists the new connection or service.

The new thread matters. Claude isn't told about a connection added after its session started, so in an older thread it doesn't list the service even though the connection is usable there. An older thread could make a correct setup look broken.